**Fields on a Linear `team`**

A `team` in the Linear GraphQL API exposes ten settings, as listed in the linear-api skill reference of Anthropic's claude-tag-plugins repository: `id`, `key`, `name`, `description`, `icon`, `color`, `visibility`, `cyclesEnabled`, `defaultIssueState` and `triageEnabled`. The `private` field is deprecated, and `visibility` should be used in its place. Beyond settings, `members` and `memberships` give team membership, and `labels` gives the labels scoped to that team.

```graphql
team { id key name description icon color visibility cyclesEnabled defaultIssueState triageEnabled }
```